An airline's developer reads chat logs and finds a traveler going in circles with the support bot over a tangled rebooking that a person should have taken over. The dashboard counts handoffs to staff, but it shows nothing about handoffs that never happened.

The metric that fits is escalation efficiency, one of the task benchmarks Anthropic suggests for a Claude customer support agent. It measures Claude's ability to recognize that a query needs human intervention and to escalate it appropriately. To compute it, track the percentage of conversations that were correctly escalated against those that should have been escalated but were not. The rebooking chat falls into that second group, which a raw handoff count misses. Aim for an escalation accuracy of 95 percent or higher.